**Q: My users take about six minutes to reply, every single time. The 5-minute prompt cache has cheaper writes, so it should still be the budget pick on Claude Fable 5.2?**

It measured as the opposite. Anthropic ran a 20-issue triage session with a 6-minute pause at each turn, and the plain 5-minute cache cost several times more than either alternative. Per-session means in USD:

| Model | 5-minute | 1-hour | Keep-alive |
| --- | --- | --- | --- |
| Claude Fable 5.1 | $22.89 | $3.01 | $2.62 |
| Claude Fable 5.2 | $20.36 | $2.61 | $2.50 |

"Keep-alive" means the 5-minute cache refreshed by resending the unchanged prefix with `max_tokens: 0` every 4 minutes. With this pause pattern, both it and the 1-hour cache came in near an eighth of the plain 5-minute bill.